# How Claude Tag Identifies Itself to Salesforce

The Salesforce connector for Claude Tag gives Claude access to CRM records in any channel where the connector is on. With it, Claude can read accounts, contacts, opportunities, and cases. Claude can also update records, but only when write access has been granted.

**Whose credential is used.** Claude does not borrow the login of the person who mentions it. It connects with a credential of its own, obtained through the OAuth 2.0 client credentials flow. A sales manager who asks Claude about an opportunity is therefore not lending Claude her Salesforce account.

**Where the credential comes from.** An admin creates a connected app in Salesforce, or an External Client App, and enables the client credentials flow on it. The admin then sets a dedicated integration user as the app's run-as user, and Claude's calls land in Salesforce under that user.

**What limits Claude's reach.** The integration user is assigned a Permission Set scoped to the objects and fields that Claude should reach. Read-only is the recommended starting point.

**How the credential is applied.** The Agent Proxy injects the Salesforce credential at the network boundary, which is outside the sandbox.

Each of these pieces answers a separate question. The connected app with the client credentials flow supplies the credential, the run-as user supplies the identity, the Permission Set defines the objects and fields in scope, and the Agent Proxy adds the credential at the network boundary.